Some Claude API types in Java are created through a static method on the class, with no builder chain involved. When code using the Anthropic Java SDK needs a `ContentBlockParam`, for instance, it can call `ContentBlockParam.ofText()`. Neither a builder nor a `toBuilder()` method is available on this type. The reason is that `ContentBlockParam` is a union, and static methods are how the SDK's unions are constructed.